Claude for Education handles an existing account under the same university email by offering a choice at login. The user can select either the previous Claude account or the new university-sponsored one. Data cannot be migrated between the two accounts. A workaround exists: the user exports data from the existing account and then uploads the conversation data, in JSON format, to the new account.